Before each deploy, a script at an astronomy outreach nonprofit checks the model names for its telescope-booking agent against an allowlist. The list was copied from a Claude API project, but this agent runs on Claude Models on Google Cloud (Anthropic managed), and its quick model asks a stronger one for guidance mid-task.

That consultation is the advisor tool, which pairs an executor model with an advisor model. On Google Cloud it is available through the Messages API in beta, with the beta header `advisor-tool-2026-03-01`.

From the Fable and Mythos families, this platform lists six models for the tool: Claude Fable 5.2, Claude Fable 5.1, Claude Fable 5, Claude Mythos 5.2, Claude Mythos 5.1 and Claude Mythos 5. Claude Mythos Preview is not among them, although the Claude API lists it for the advisor tool. The developer removes that one entry from the Google Cloud allowlist.